# Decision guide: which login fix does a Claude Code Remote Control error need?

Remote Control connects claude.ai/code or the Claude mobile app to a Claude Code session on your machine. It needs a Pro, Max, Ultra, Team, or Enterprise plan, and API keys are not supported. When it refuses to start, match the wording to choose the fix.

| Message | What it indicates | Action |
|---|---|---|
| `Remote Control requires a claude.ai subscription.` | You aren't signed in with a claude.ai account | `claude auth login` |
| `You must be logged in to use Remote Control. Remote Control is only available with claude.ai subscriptions.` | Same cause, reported by `claude remote-control` | `claude auth login` |
| `Remote Control requires claude.ai subscription auth.` plus a credential name | You are signed in, but an API key or token takes precedence | `claude auth login`, remove the credential, restart Claude Code |
| "Unable to determine your organization for Remote Control eligibility" | Cached account information is stale or incomplete | `claude auth login` |
| "Remote Control isn't enabled for this account" | The availability check for your signed-in account came back off | `claude auth logout`, then `claude auth login` |

Two rows need more detail.

For the credential case, the message names `ANTHROPIC_API_KEY`, `ANTHROPIC_AUTH_TOKEN`, or `apiKeyHelper`. Delete either variable wherever it is set, which may be your shell environment or the `env` block of a settings file. For `apiKeyHelper`, delete that setting.

For the last row, the typical cause is cached entitlements that went out of date after a plan change, and logging out and back in refreshes them. If your Claude Code version is old, update it as well.